"Stateful resource" is the term that describes a Claude Managed Agents session, and it has a retention consequence: the session's transcript stays stored until the developer deletes it. This is a different matter from the agent's context, which starts fresh in each new session by default; carrying information forward is the job of memory stores (beta). Managed Agents is not eligible for zero data retention (ZDR), apart from self-hosted Managed Agents under Legacy ZDR.